**"Use a different name on invoices" in Claude billing**

"Use a different name on invoices" is a checkbox for Claude Pro, Max, and Ultra subscriptions purchased on the web. Checking it lets invoices carry a name other than the one tied to the payment method. The box appears when you add or update your payment method in Settings > Billing. It does not alter invoices that are already paid, because a finalized, paid invoice cannot be edited.